An engineer at a data startup is curious how a company serving many marketing teams actually reaches Claude: which models it runs, through which cloud, and on what data terms. Supermetrics, the European company behind a Claude connector for marketing data, offers one example. When Anthropic published its case study, Supermetrics was using two models, Claude Sonnet 5 and Opus 5, and it accessed them through Google Cloud's Agent Platform. On data handling, the case study reports that Supermetrics held zero-retention agreements with both its model providers and its cloud providers. These details describe Supermetrics' setup at the time of the case study.